**How do I edit an OpenTelemetry export destination that already exists in my Claude API organization?**

Send a `POST` request to `/v1/organizations/telemetry_destinations/{destination_id}`. A telemetry destination is the OTLP/HTTP endpoint that receives your organization's exported spans. The path parameter `destination_id` is the destination's ID, which has the form `tdst_...`.

This one endpoint, Update a Telemetry Destination, handles three kinds of change: the destination's settings, its state (enabled or disabled), and which workspaces it covers. Put the fields you want to change in the JSON body, and include at least one. The call returns the `TelemetryDestination` object.